**Q: Here's a frustrating one. My hook seems to fail, but Claude Code shows me nothing, no message, no clue. Where do I even start looking?**

Start with the three checks that the plugin-dev hook-development scripts README gives for a hook that fails silently. First, look at the script's exit codes, which should be 0 or 2. Second, make sure that errors go to stderr, the standard error stream, by redirecting them with `>&2`. Third, validate the structure of the JSON that the hook outputs. The plugin-dev toolkit's scripts help here: `test-hook.sh` shows exit codes with their meanings and validates output JSON, while `hook-linter.sh` checks exit code usage and error output to stderr.